A Linux install of the TypeScript Agent SDK that is about twice the expected size can come from having two platform packages, one built for glibc and one for musl. From Agent SDK v0.2.141 onward the cost is space rather than correctness, because the SDK still starts the right Claude Code binary. Both packages get installed when the package manager doesn't apply npm's `libc` field, which is the case with Yarn 1.x.